Priya has spent an hour with Claude Code tracing a billing bug and now wants a helper agent to explore one theory. She does not want to explain the whole investigation again, and she would rather not sit waiting while the helper works.

Claude Code 2.1.232 turned subagent forking on by default. A subagent spawned with this type inherits the full conversation and the prompt cache of the session it came from:

```
subagent_type: "fork"
```

The forked helper therefore starts with everything Priya and Claude have already discussed. The same release changed where spawned agents run: in interactive sessions, agent spawns that are not teammates began running in the background by default. That default was stated for non-teammate spawns in interactive sessions, which covers a helper launched from Priya's terminal conversation.